Plain-function guardrails are the Claude Agent SDK (Python) equivalent of the OpenAI Agents SDK's guardrail decorators. You call them in your own run function: the input check before the client starts, the output check on `ResultMessage.result` once the loop ends. No tripwire exception is raised. A failed input check returns early, and a failed output check overrides the result. Here both checks return `(allowed, message)` and `options` is a `ClaudeAgentOptions`.

```python
async def run_claude(msg):
    allowed, rejection = has_dollar_amount_check(msg)
    if not allowed:
        return rejection
    messages = []
    async with ClaudeSDKClient(options=options) as client:
        await client.query(msg)
        async for event in client.receive_response():
            messages.append(event)
    final = messages[-1].result
    ok, override = has_decision_check(final or "")
    return final if ok else override
```